A security researcher hired by a retailer looks for a way a staff member could pass off a homemade plugin as the company's own. She tries registering a personal marketplace with the company marketplace's name.

That works against one check in Claude Code's sec-default mod. At `tool.register`, the mod lets a plugin in the `user` tier (a person's installed plugins) keep its name when its id, `<name>@<marketplace>`, is one that managed `enabledPlugins` turn on. A person who registers a marketplace of their own under the organization's marketplace name gets an equal id, and so gets the exemption.

The gain is limited: it gives that plugin what every plugin had before this hold existed. The retailer can close the gap today with `strictKnownMarketplaces` in managed settings, which allows no other marketplace source.